You can renew expired AWS credentials from inside an interactive Claude Code session instead of switching terminals, provided `awsAuthRefresh` (the configured AWS refresh command) is set. Type `/login`, pick **3rd-party platform**, then look under **Using 3rd-party platforms** and select **Claude Platform on AWS · refresh credentials**. Claude Code then executes the refresh command that the `AWS credentials expired or invalid` message named, and no restart is needed. If the hint says credentials are managed by this environment, retry or contact your administrator instead.